Automation that runs with no interactive terminal cannot use the terminal view of a Claude Managed Agents session, because `ant beta:sessions connect` depends on one. The lone exception is its `--web` mode, which serves the Console's session viewer locally. For scripted use, Anthropic's `ant` CLI splits the job in two: following events is handled by `ant beta:sessions:events stream`, and posting them by `ant beta:sessions:events send`.